# Worked Calculation: How Long Between Deprecation and Retirement of a Claude Model?

Anthropic gives at least 60 days' notice before it retires a publicly released Claude model, and it announces each retirement beforehand at platform.claude.com/docs/en/about-claude/model-deprecations, where every API deprecation appears with its recommended replacement. Counting days on past cases from Anthropic-operated platforms shows how much time developers actually had between the two dates.

| Model | Deprecated | Retirement | Days |
| :--- | :--- | :--- | :--- |
| `claude-3-7-sonnet-20250219` | October 28, 2025 | February 19, 2026 | 114 |
| `claude-3-5-haiku-20241022` | December 19, 2025 | February 19, 2026 | 62 |
| `claude-3-haiku-20240307` | February 19, 2026 | April 20, 2026 | 60 |
| `claude-opus-4-20250514` | April 14, 2026 | June 15, 2026 | 62 |
| `claude-sonnet-4-20250514` | April 14, 2026 | June 15, 2026 | 62 |
| `claude-opus-4-1-20250805` | June 5, 2026 | August 5, 2026 | 61 |
| `claude-sonnet-4-5-20250929` | September 30, 2026 | November 30, 2026 | 61 |
| `claude-opus-4-5-20251101` | November 23, 2026 | January 22, 2027 | 60 |

Take the last row as a check. From November 23 there are 7 days left in November, 31 in December and 22 in January, which sum to 60. Claude Opus 4.5 is listed as Deprecated, while the seven models above it are Retired.

Seven of the eight intervals fall between 60 and 62 days. Only `claude-3-7-sonnet-20250219` had a much longer window, so a migration plan sized to the 60-day minimum fits this record.

One deprecated model cannot be added to the calculation. `claude-mythos-preview` has a deprecation date, June 9, 2026, but its retirement date has not been announced, so there is no second date to subtract from.